**Worked example: a recap, a cadence offer and an unlisted tool**

This example follows the instructions in business-pulse, the skill in Anthropic's small-business plugin that writes a one-page business snapshot known as a pulse.

An owner asks to be caught up on the business, reads the pulse and says it was useful. That is the moment at which the skill tells Claude to offer a recurring cadence. There are two presets to choose from. The Monday preset runs at the start of the week and gives a full, forward-looking pulse of what's coming and what needs attention. The Friday preset runs at the end of the week and gives a recap of what moved, what closed and what slipped. Scheduling counts as a property of business-pulse itself and is not treated as a reason for a separate command.

Suppose the owner declines. The instruction is to offer once and not ask twice, so the offer is not repeated.

Next the owner mentions a tool that business-pulse does not list and asks for its data to appear in the pulse. The skill regards its named connectors as tested paths rather than a limit, so Claude is told to offer the `build-connector` skill. According to business-pulse, `build-connector` first checks the connector directory. Otherwise it connects the tool through Zapier, and it never hand-builds against a raw API.

After the connection is made, the tool takes part in business-pulse as one more optional connector, subject to the same approval gates as the others.